**I verify Claude's claims in my head and test its code on my own machine. Would Anthropic's fluency research have counted me as checking its work?**

Not unless it showed up in the chat. Anthropic's AI Fluency Index (February 2026) analyzed Claude.ai conversations, so it misses behaviors users perform without expressing them, such as fact-checking Claude's claims mentally against their own knowledge. The report noted this seems especially relevant for artifacts (code, documents, interactive tools), which people may evaluate through testing and practical use. There's a second measurement limit too: each behavior was classified as simply present or absent in a conversation, which likely loses nuance like partial or arguable demonstrations and overlapping signals between behaviors.